**Interactive connectors: choosing the service and fixing a missing app**

An interactive connector displays its service's app in a Claude conversation when asked for something it can show. If more than one connector could answer the request, name the wanted service in the message, or turn the other connectors off in the message box's **+** menu. If the app doesn't appear, check in the **+** menu that the connector is on, then ask again and name the service. The Claude Help Center entry "The interface isn't appearing" lists more to try.